A conversation that uses a remote MCP server can run for several turns and then return a 400, even though the application left its messages alone. One cause is that the server's tools changed between requests. Claude Opus 5.6, Claude Sonnet 5.6, Claude Fable 5.2 and Claude Mythos 5.2 treat such a change as a history edit. For multi-turn code built on the Claude API's beta MCP connector, the remedy is pinning the server's tool list.